The Free Law Project and the Justice Technology Association are two organizations that Anthropic named as partners in its article "Claude for the legal industry." Anthropic said it was partnering with them, and with others, and described these groups as working to put legal help within reach of people who can't currently access it. The announcement accompanied the release of new MCP connectors and practice-area plugins for Claude.